FX Carry Trade is a workflow in the FX & Macro area of the LSEG plugin for Claude. It evaluates carry opportunities in foreign exchange using spot and forward curves. It maps carry-to-vol ratios, which set carry against volatility, across tenors, the different lengths of time to maturity. It also assesses vol skew, the variation of implied volatility across option strikes, for risk signals.